Some code changes call for a technical design step before implementation in the Harness Loop plugin by Thinh Le: those that add or modify an interface, a data shape, stored state or a dependency, and those that add or modify behaviour spanning more than one area. That step is the second of the loop's five stages, and the skill for it is named `harness-tech-design`.